Colleagues keep celebrating one-point gains on the eval for a job-posting classifier, and its developer has resorted to footnotes saying the difference might be chance.

The hillclimb state schema (v2), which feeds the eval report `report.html`, has a shape for a score with its uncertainty: `SplitScore`. Only `score`, a number, has to be present. Four fields are optional. `ci_lo` and `ci_hi` give the confidence interval bounds, `n` gives the count, and `significant` is a boolean judged against the baseline variant. When `significant` is false, the report greys the score out and attaches a "within noise" badge, so the caveat sits on the number itself.

```json
{
  "score": 0.81,
  "ci_lo": 0.74,
  "ci_hi": 0.88,
  "n": 120,
  "significant": false
}
```

With this entry, readers see 0.81 greyed out and labelled as within noise relative to the baseline.